Rampify, a Claude marketplace plugin for SEO and AI search visibility, lets users plan content from real demand. A user can research keyword volumes for their market and cluster keywords by the page that should rank for them. Each need can be weighed against what Google and its AI Overview already show. The user can then file a content spec, which lists what the page must cover.